**Q: My script asserts that `latest_version_id` equals `served_version_id`, and it failed right after a colleague saved a plugin edit in claude.ai. Bug?**

No, the assertion is too strict. In the Plugins API for Claude Enterprise organizations, `latest_version_id` on a `BetaPlugin` object names the newest version, while `served_version_id` names the version that claude.ai serves to members. They differ for as long as the newest version is not the served one. Your colleague's edit fits a known case: a version saved in claude.ai can be waiting for its content scan, and during that wait the newest version isn't yet served. Treat a mismatch as a normal state that means members are on something other than the newest version.